**Q: Our teams use React Native, Electron and, for one project, Unreal Engine. What does Zoom's Meeting SDK look like on each of those?**

All three are described as wrappers in the Zoom plugin's `build-zoom-meeting-sdk-app` skill. The React Native SDK is an iOS/Android wrapper, and its guide covers join/start flows and bridge setup. Electron gets a desktop wrapper, with a guide on auth/join flows, module controllers and raw data. For Unreal Engine there is a C++/Blueprint wrapper, and its guide explains wrapper behavior and SDK mapping. The Unreal reference map, `unreal/references/unreal-reference-map.md`, also includes version-lag notes.